**Q: My understanding is that Zoom Phone call handling settings are tied to an extension. Is that correct?**

Yes. In the Zoom Phone API, as inventoried in the Phone reference of the partner-built Zoom plugin in Anthropic's knowledge-work-plugins repository, all four Call Handling paths include an `extensionId`. Reading the settings takes only that ID, while changing them also takes a `settingType`:

```
GET    /phone/extension/{extensionId}/call_handling/settings
POST   /phone/extension/{extensionId}/call_handling/settings/{settingType}
PATCH  /phone/extension/{extensionId}/call_handling/settings/{settingType}
DELETE /phone/extension/{extensionId}/call_handling/settings/{settingType}
```

The operation IDs, in that order, are `getCallHandling` (get the settings), `addCallHandling` (add a setting), `updateCallHandling` (update a setting) and `deleteCallHandling` (delete a setting). Each write targets one setting type.